**Q: I store Claude conversation messages with an extra `id` by extending the SDK's message interface. That stopped compiling on TypeScript SDK v1. Was the type removed?**

`Anthropic.MessageParam` still exists in `@anthropic-ai/sdk` v1, the Claude API SDK release that uses API version `2026-10-21`, but it changed from a single interface to the union `UserMessageParam | AssistantMessageParam | SystemMessageParam`. A union can't appear after `extends` on an interface, and a class can't implement it. Declare a type alias with an intersection:

```typescript
// Before
interface StoredMessage extends Anthropic.MessageParam {
  id: string;
}

// After
type StoredMessage = Anthropic.MessageParam & { id: string };
```

If your interface or class only ever represents one role, the other fix is to name that role's type, such as `UserMessageParam`.